AWS Transform's listing in the Claude plugin marketplace includes two example prompts for analysis tasks. Asking Claude to "assess this codebase for tech debt" runs the plugin's continuous modernization analysis, which scans repositories for problems and upgrade opportunities. The prompt "find security vulnerabilities in my repos" scans for CVEs and security issues.